**Can a Claude Tag audit be fully scripted, start to finish, with no one opening claude.ai?**

Not completely. The lists in the Claude Tag API (beta, Claude Enterprise only) leave out some access and channels, so a full audit closes with two steps.

First, check claude.ai for what the lists omit. Bundle targets show only channels and workspaces, Bundles that Claude Tag manages aren't listed, and channels or Grid workspaces that aren't set up don't appear.

Second, flag the settings and access that your policy forbids. Two examples are an unapproved channel where Claude is turned on and a guest policy of `allow`.